A contractor named Bea splits her week between two clients, each with its own Claude apps gateway. The first client's analyst notices that the last stretch of her Wednesday activity is missing from their collector and wonders whether it will turn up later.

It won't. That client uses direct export, where a managed policy sets `OTEL_EXPORTER_OTLP_ENDPOINT` so that Claude Code sessions signed in through `/login` send telemetry straight to the collector instead of through the gateway relay. Those exports end as soon as the developer signs out or signs in to a different gateway. Claude Code discards every batch still waiting at that moment and doesn't send it.

Bea had switched to her second client's gateway, so the unsent batches were dropped. Direct export is available on developer machines running Claude Code v2.1.265 or later.